Two jobs have to be done for a command-line chatbot to work with documents through Claude. One is taking the user's input and talking to Claude; the other is offering tools that read documents and update them. In the chatbot project of Claude Academy's "Claude with Google Cloud's Vertex AI" course, the first job belongs to the MCP client and the second belongs to the MCP server, and these are the system's two main components.